Claude's healthcare connectors link it to outside data that healthcare work depends on. Anthropic's healthcare solutions page names four that Claude can connect to: the CMS Coverage Database, ICD-10, the NPI Registry and PubMed. Anthropic presents these connections with the line "Coverage policies, coding systems, and clinical guidelines, all in one place." In a sample prior authorization review on the same page, the audit trail credits the NPI lookup to the NPI Registry MCP and the coverage search to the CMS Coverage Database MCP.